**Q: What does Anthropic's clinical trial protocol skill mean when it says someone is "lost to follow-up"?**

In the clinical-trial-protocol skill, part of Anthropic's anthropics/healthcare GitHub repository, a participant is lost to follow-up (LTFU) when they fail to return for scheduled study visits and cannot be contacted despite documented attempts. Both parts matter: missed visits alone do not meet the definition unless documented efforts to reach the person have also failed. Step 3 of the skill, which drafts the intervention details of a study protocol, tells Claude to cover this topic in subsection 7.3, "Lost to Follow-Up", at a length of about 20 lines. The protocols that the skill generates are preliminary and carry no FDA or IRB approval.